"What exactly should the model decide, and what should our server do?" An IT lead at a language school asks this while planning a bot for teachers, who will write things like "show me my meetings" or "how do I use this?" in Zoom Team Chat.

The team-chat skill in the partner-built Zoom plugin (GitHub repository anthropics/knowledge-work-plugins) recommends a flow that divides these jobs. The large language model (LLM) classifies each message by intent, meaning what the user wants. The intents it names are meeting actions, help and status. The backend then executes safe actions, with creating meetings and listing meetings given as examples.

Applied to the school, "show me my meetings" would be classified as a meeting action, and the backend would list the meetings. "How do I use this?" would be classified as help. The flow ends by sending a structured response back to Team Chat.